A Ruby math helper that labels Claude Opus 5.6's reasoning and its final answer differently has to handle two block types, each with its own reader method. A `case` on the type Symbol sends `:thinking` blocks to `.thinking` and `:text` blocks to `.text`. On the request side, the Anthropic Ruby SDK argument is `thinking: { type: "adaptive" }`.

```ruby
message = client.messages.create(
  model: :"claude-opus-5-6",
  max_tokens: 16000,
  thinking: { type: "adaptive" },
  messages: [{ role: "user", content: "Factor 1001 into primes." }]
)

message.content.each do |block|
  case block.type
  when :thinking then puts "[reasoning] #{block.thinking}"
  when :text then puts "[answer] #{block.text}"
  end
end
```